`prefix_binding_mismatch` and `model_binding_mismatch` are two `reason` values in the Claude Messages API's `input_transformations` report on replayed thinking blocks (beta header `thinking-binding-controls-2026-08-01`). The first means that your conversation history changed between requests, for example through truncation or a re-rendered system prompt, on a model with preserved thinking such as Claude Fable 5.2. The second means that the conversation moved to a model that cannot read the thinking block. A `model_binding_mismatch` is not a bug in your code.